`resource_arn` is a read-only string on each entry in `items` of the `anthropic_beta_bedrock_agents` data source, part of the Anthropic Terraform provider (public beta). It holds the ARN of the agent itself, not the ARN of an IAM role. The value never changes. For an agent that was created without an ARN, `resource_arn` is null.

```hcl
data "anthropic_beta_bedrock_agents" "all" {}

output "agent_arns" {
  value = data.anthropic_beta_bedrock_agents.all.items[*].resource_arn
}
```